The 2026 Agentic Coding Trends Report, published by Anthropic, summarizes the research on working with AI in two parts. First, AI is a constant collaborator. Second, using it effectively requires active supervision and validation by people, and the report says this holds especially in high-stakes work. The report presents the finding as settled, introducing it with the words "The research is clear."